**Q: All the Fable models count against one shared rate limit, right? That's how our capacity dashboard is built.**

That holds for two of them. Claude Fable 5 and Claude Fable 5.1 share a single rate limit, but Claude Fable 5.2 has a rate limit of its own. Your dashboard needs a separate line for `claude-fable-5-2`.

The headroom you see today on `claude-fable-5` describes the shared limit, and it doesn't tell you what is available on the newer model. Look up your organization's rate limits for Claude Fable 5.2 and compare them with your expected load before you move production traffic from `claude-fable-5` to `claude-fable-5-2`.